**Which field is the real verdict, and is it just pass or fail?**

*My code treats the result of the Claude API's beta `mcp_oauth_validate` call as binary: `"valid"` means good, anything else means a bad credential. Is that right?*

Not quite, because the top-level `status` of a vault credential validation has three values: `"valid"`, `"invalid"` and `"unknown"`. That field is the overall verdict of the probe, so it is the correct one to read. `"valid"` means the MCP OAuth credential successfully authenticated against its MCP server. `"invalid"` covers a rejected credential or a missing access token. `"unknown"` means the probe couldn't decide, so treating it as a failure would mislabel credentials that may work. Give each of the three values its own branch.